# Message cards in the Zoom Chatbot API

A message card is a structured, possibly interactive message sent by a Zoom chatbot. The Zoom plugin's Team Chat skill, `build-zoom-team-chat-app`, catalogs ten card components, which can be grouped by purpose.

*Display.* `header` gives a title and subtitle, `message` holds plain text, `fields` shows key-value pairs, and `attachments` carries images with links.

*Layout.* `section` groups content beside a colored sidebar, and `divider` draws a horizontal line.

*Input.* `actions` supplies buttons, `form_field` is a text input, `dropdown` is a select menu, and `date_picker` handles date selection.

In the skill's example request, a card is the `content` object. Its `head` contains `text` and a `sub_head` that has its own `text`. Its `body` is an array of components distinguished by `type`:

```javascript
content: {
  head: {
    text: 'Build Notification',
    sub_head: { text: 'CI/CD Pipeline' }
  },
  body: [
    { type: 'message', text: 'Deployment successful!' },
    {
      type: 'fields',
      items: [
        { key: 'Branch', value: 'main' },
        { key: 'Commit', value: 'abc123' }
      ]
    },
    {
      type: 'actions',
      items: [
        { text: 'View Logs', value: 'view_logs', style: 'Primary' }
      ]
    }
  ]
}
```

Both `fields` and `actions` use an `items` list, but the item shapes differ. A field has a `key` and a `value`, while a button has `text`, `value` and `style`. The available button styles, per the skill, are Primary, Danger and Default.

Interaction with a card returns to the app as webhook events. Clicking a button triggers `interactive_message_actions`, used for handling button actions. Submitting a form triggers `chat_message.submit`, used for processing the form data.